**Q: I'm new to Claude Desktop on third-party (3P). How is Chat different from a task or a Code session? They all look like places to talk to Claude.**

A: The difference is how much of your machine Claude can work with. In Claude Desktop on 3P, tasks and Code sessions have access to the folders you grant and to a code-execution environment. Chat is a conversational surface meant for quick questions and drafting, and it deliberately gives Claude only a small set of tools, such as read-only access to files you attach and a scratch directory for the conversation. Claude can use the capabilities defined for Chat and nothing else on the machine. Pick Chat to ask something or draft text, and pick a task or Code session when the work calls for granted folders and a code-execution environment.